Resending an entire conversation on every turn is the standard way to give Claude context, since the Claude API keeps no memory of previous messages. Some developers would rather not transmit the full message list each time someone writes. For those apps, Claude Platform has an alternative to try, called message threads, which is in beta.